**Keeping request semantics apart from execution tracking in MCP tasks**

Request parameters define the operation being performed, while concerns such as progress tracking and task management are orthogonal to it. To preserve that separation of concerns, the authors of the Model Context Protocol's experimental tasks feature kept task details out of dedicated request parameters and carried them in the `_meta` field. The design decision is called metadata-based augmentation in SEP-1686 (Tasks), dated 2025-10-20. That proposal records the design behind tasks in the `2025-11-25` specification and does not reflect protocol changes made after it was finalized.